**Q: I found a RUNBOOK.md under the Unity Video SDK skill in the Zoom plugin. Does the skill need that file to work?**

No. The file, `skills/video-sdk/unity/RUNBOOK.md`, is the Video SDK Unity 5-Minute Preflight Runbook in the partner-built Zoom plugin in Anthropic's knowledge-work-plugins GitHub repository. It describes itself as a recommended operational convention and states that it is not a required skill file. The skill's entrypoint is `SKILL.md`. The runbook is a short checklist to run through before deep debugging of a Zoom Video SDK integration in Unity. It covers the integration surface, credentials, lifecycle order, event and state handling, cleanup, a few quick probes and a fast decision tree for common failures.